**Mailtrap plugin for Claude**

Mailtrap is a plugin listed in the Claude marketplace on claude.com. Its listing sums up its job in one line: "Send emails and manage templates using Mailtrap". The plugin takes its name from Mailtrap.io, the email platform that it works with, and the marketplace page offers an "Add to Claude" link for it.